To work efficiently in a codebase, Claude needs context about it, and that context is stored as project memory in CLAUDE.md files. Keeping this memory fresh and effective, so that the needed context is there, is the stated aim of a plugin in the Claude marketplace. That plugin is called CLAUDE.md Management.